A translation bureau's Rust service reaches Claude through a company gateway and records each message ID beside the job number. Suppose a response arrives in a shape that the service can't turn into a message: the job row would be left with no ID to trace.

The Anthropic Rust SDK (beta) reports a response that doesn't match its type as `CallError::Decode`, and the error still gives access to the response. Calling `unvalidated()` on it allows reading one field at a time:

```rust
match client.messages().create(params).await {
    Ok(message) => println!("{}", message.id),
    Err(CallError::Decode(error)) => {
        eprintln!("{error}");
        if let Some(message) = error.unvalidated::<Message>() {
            println!("{}", message.id()?);
        }
    }
    Err(error) => return Err(error.into()),
}
```

The access style differs between the arms. A validated message has the field `id`, whereas the unvalidated view uses the method `id()` followed by `?`, inside an `if let Some` check.